**Which address do the requests go to?**

Ingrid is a network engineer troubleshooting a colleague's connection. The colleague runs Claude Code against the company's AWS-billed workspace, yet Ingrid can't find a hostname anywhere in his configuration.

None was entered, because Claude Code calculates it. For Claude Platform on AWS, the Anthropic-operated Claude API with AWS authentication, Claude Code computes the base URL from the AWS region using this pattern:

```
https://aws-external-anthropic.{region}.api.aws
```

With the region `us-east-1`, the result is `https://aws-external-anthropic.us-east-1.api.aws`. Claude Code resolves the region with the same precedence that it uses for Amazon Bedrock.

To override the URL directly, Ingrid sets `ANTHROPIC_AWS_BASE_URL`. Running `/status` inside Claude Code shows the `AWS region`, and it shows the `Claude Platform on AWS base URL` if an override is set, so she can see whether her colleague already changed the address.